`.sre-state.json` is the state file of Anthropic's "Ship Your First Managed Agent" workshop app. It records the IDs of the cloud resources the app creates, and the app reuses those IDs, so a restart creates nothing new. The same file limits cleanup. The command below removes only the resources listed in the user's own state file, and the workshop README advises trying it with `--dry-run` first.

```bash
python cleanup.py
```